Kenji, a mobile developer, suspects that his long Claude Code sessions are running into trouble with the amount of material Claude is holding at once. His habit is to restart and hope, or to message a colleague who knows the tool better.

The `/context` command lets him investigate on his own. Context is the material that Claude works with in a conversation, and Claude Code 1.0.86 (August 22, 2025) added the command to help users debug context issues themselves. Kenji types it inside the session:

```
/context
```

Provider matters for early versions: the command was enabled for Bedrock and Vertex later, in version 1.0.126 (September 26, 2025). Version 2.0.8 (October 4, 2025) then fixed how `/context` counted thinking blocks.